**Can a project use a tag value that isn't on the key's list?**

Some project tag keys restrict projects to the active values on the key's list, while others accept any valid value. Even the permissive keys have an exception: a listed value that has been archived cannot be given to a project. In the Claude Admin API for project tags, a beta for eligible Claude Enterprise organizations, the `BetaProjectTagKey` field that tells the two apart is the boolean `allow_any_value`. The restricted case is `false` and the permissive case is `true`.